**When a hook's approval has no effect in auto mode**

Suppose a hook bundled with a subagent returns `"allow"` for a tool call, yet the approval changes nothing. On Claude Code v2.1.345 or later, that is expected when the session runs in auto mode, where a classifier rather than the user reviews actions. Approvals are disregarded there if they come from a `PreToolUse` or `PermissionRequest` hook belonging to a skill, a command, or a subagent. Denials from those hooks still count. For two tools, `ExitPlanMode` and `AskUserQuestion`, answering `"allow"` with `updatedInput` continues to work.